**Q: Writing an on-call checklist for `cmek_key_disabled` on Claude Platform. It's just "re-enable the key," correct?**

That covers only the first possibility. This 400 error means your key management service refused Anthropic's call to the customer-managed encryption key (CMEK), and it has four causes to check in this order:

1. The key is disabled.
2. Anthropic's access to the key was removed. The setup page for your provider shows the access Anthropic needs.
3. On AWS KMS, the key policy lists workspaces but omits this one.
4. On AWS KMS, an IP condition blocks Anthropic's outbound IP addresses.

The last two are specific to AWS KMS. Fix whichever cause you find, and note in the checklist that two limits apply when access returns.